Anthropic's anthropics/skills repository on GitHub contains example skills for Claude, which are folders of instructions, scripts and resources for specialized tasks. On licensing, its README states: "Many skills in this repo are open source (Apache 2.0)." The license named is Apache 2.0, and the word used for how much of the collection it covers is "many."